`low` effort on Claude Platform promises neither a fixed number of tokens nor a response free of thinking. The effort parameter, which influences how many tokens Claude spends, is a behavioral signal and not a strict token budget. Given a sufficiently difficult problem, Claude continues to think at the lower levels. The amount of thinking is simply smaller than it would be at a higher level.